**We're keen to start choosing settings for our Claude Enterprise rollout, but a couple of prerequisites are still fuzzy. How do we know we're ready?**

Go through the six prerequisites and write down two things for each: its current status and who at your company owns getting it done. The six are two directly assigned Owners, an identity provider connection with single sign-on enforced, a provisioning app in the identity provider, a verified domain with claiming on, a naming convention for Claude groups, and an identified billing owner. Resolve any hard block that isn't in place, and any prerequisite that has no owner, before you begin deciding settings. The naming convention and billing owner can run in parallel, but each still needs a person responsible for it.